**Reusing a Claude Code gateway URL in Claude Desktop on 3P**

A team that already gives Claude Code a Microsoft Foundry gateway address in `ANTHROPIC_FOUNDRY_BASE_URL` can reuse it for Claude Desktop on 3P. The scheme has to be `https`. Plain `http` is permitted only for a proxy on the device's own loopback address, and only when the value comes from an MDM profile or the local configuration file; loopback values can't arrive in a bootstrap server response. The Claude Desktop key that takes this URL is `inferenceFoundryBaseUrl`.